**The Anthropic account team and self-hosted Claude Managed Agents**

Your Anthropic account team is the point of contact for obtaining self-hosted Claude Managed Agents. Access is requested through that team. The self-hosted product is deployed in one of two ways: on Kubernetes or on Docker Compose. Its upgrade procedure covers both, with separate preparation steps for each platform. If you belong to a Claude Console organization that already has access, sign in to the Claude Console and switch to that organization.